An online retailer's finance analyst wants browser-openable reports for 45,000 orders and for a log of 300,000 transactions. The data size guidelines of the build-dashboard skill (`/build-dashboard`), in Anthropic's Data Analyst plugin from the repository anthropics/knowledge-work-plugins, treat the two differently.

For 10,000 to 100,000 rows, the guidance is to pre-aggregate server-side, meaning to summarize the rows before they reach the browser, and embed only the aggregated data. His 45,000 orders would go in as summaries of this shape:

```javascript
const CHART_DATA = {
    monthly_revenue: [
        { month: '2024-01', revenue: 150000, orders: 1200 },
    ]
};
```

Datasets over 100,000 rows are "Not suitable for client-side dashboard." For the 300,000 transactions, the guidelines direct him to use a BI tool or paginate instead.